**Close Packet Format Reference (month-end-prep skill)**

The Close Packet Format Reference is a document inside the month-end-prep skill of Anthropic's small-business plugin, which lives in the GitHub repository anthropics/knowledge-work-plugins. It defines the close packet as exactly two files. One is an xlsx workbook, and the other is a PDF summary that fits on a single page. The file sits at `small-business/skills/month-end-prep/reference/close-packet-format.md` and specifies the naming, sheets and layout of both deliverables.